`"ref": "refs/heads/main"` under `match.claims` pins a GitHub Actions federation rule to a protected branch. Workload Identity Federation (WIF) then issues Claude API access tokens through that rule only when the identity token's `ref` claim matches, so pull-request runs and feature branches are left out. Substitute your release branch if that is the one you protect.

```json
"match": {
  "subject_prefix": "repo:your-org/your-repo:*",
  "audience": "https://api.anthropic.com",
  "claims": { "ref": "refs/heads/main" }
}
```